`disableSideloadFlags` is a Claude Code managed setting that changes how Cowork (local mode) works: once it is set, Claude Desktop passes no plugins to Cowork tasks. It applies because Cowork runs Claude Code on the member's computer, where tasks read a `managed-settings.json` file or a Claude Code policy from device management. It stops applying to Cowork if the Claude Desktop policy sets `requireCoworkFullVmSandbox` to `true`.